**Can I use the number of session rows as a count of tasks completed?**

*Building a usage report from the Compliance API.*

Rows and tasks don't line up. In the Claude Enterprise Compliance API, a local session is one that runs on a user's machine, and each record corresponds to one client session ID. Opening a new conversation in the client starts a new record, and so does clearing the context, even when the person is continuing the same piece of work. A single task can therefore span several records.

Claude Science adds another split: a conversation that continues across some app updates appears as two sessions. These behaviors are expected and don't indicate duplicate data in the list.